**`id` or `invite_id` in the delete-invite response?**

*My code reads `id` from the response after removing a pending org invite with the Claude API. I see there's also an `invite_id`. I thought `id` was the standard one. Are they different things?*

They hold the same value, but `id` is the one to move away from. In the response of the Claude API's Delete Invite endpoint (`DELETE /v1/organizations/invites/{invite_id}`, in the beta organization endpoints), `id` is deprecated, and `invite_id` is its replacement. Because `id` always matches `invite_id`, switching your code over will not change the value you get. If you delete `invite_015gWxCN9Hfg2QhZwTK7Mdeu`, both fields contain that string; read it from `invite_id`.